A test project is the way to validate a design system that standalone Claude Design (claude.ai/design) has generated from your brand assets. Create the project, give it a prompt, and check whether the output matches your brand. Suitable prompts include "Create a landing page for [your product]," "Design a dashboard showing [relevant metrics]," and "Make a one-pager about [a topic your team commonly presents on]," with the bracketed parts filled in.